Screenshots in quick entry, the Claude desktop app's small window that opens over other apps, let a Mac user show Claude what is on the screen. Hover over a window to send a screenshot of it, or drag to capture only part of the screen. The first time, choose Turn on screenshots. Files are attached in the desktop app by dragging them onto the app icon or opening them with Claude. A typical request with a screenshot is "Summarize what's on my screen right now."